**Checking a slash command's argument with grep**

To find out whether the argument given to a Claude Code plugin command has an acceptable value, the command can echo `$1` (its first positional argument) into `grep -E` with an anchored regular expression, then print a result word.

```markdown
Validate input: !`echo "$1" | grep -E "^pattern$" && echo "OK" || echo "ERROR"`
```

Here `pattern` stands for the expression that the argument must match. Among the common patterns in plugin-dev's command-development skill, in the anthropics/claude-plugins-official repository, this one is named input validation.